A tool's `strict: true` setting works alongside `tool_choice` `{"type": "auto"}` in the Claude API: when `stop_reason` is `tool_use`, the arguments are valid against the tool's schema. Pairing it with `tool_choice` `any` applies only on models that support forced tool use, such as Claude Opus 5 and Claude Fable 5, and not on models like Claude Opus 5.6 that reject `any`.

```json
{
  "name": "get_weather",
  "description": "Get current weather for a location",
  "strict": true,
  "input_schema": {
    "type": "object",
    "properties": {"location": {"type": "string"}},
    "required": ["location"]
  }
}
```